**If a Claude Haiku 5.5 prompt goes slightly over 100,000 tokens, I only pay extra on the overflow, like a tax bracket, correct?**

It doesn't work like a bracket. On the Messages API, once a Claude Haiku 5.5 prompt passes 100,000 tokens, every token in that request is billed at 5 times the price, including the output. Cache reads and cache writes count toward the 100,000.

Compaction, which shrinks a long conversation, keeps you under the line in two ways. You can compact between tasks before the prompt gets that large. Or, with compaction at a token threshold, set `trigger` a little below 100,000 minus the largest growth your prompt shows between requests. The default `trigger` is 150,000, which is above that limit.